**Is `anthropic.File()` only for things opened with `os.Open()`?**

*The name makes me think it needs a real file handle. My unit test just has a string literal.*

It accepts a reader, so in-memory content works as well as a file on disk. In the Anthropic Go SDK, `anthropic.File(reader, fileName, contentType)` wraps the reader and sets both the upload's name and its content type. Put the result in the `File` field of `anthropic.FileUploadParams`:

```go
fileMetadata, err := client.Files.Upload(context.TODO(), anthropic.FileUploadParams{
	File: anthropic.File(strings.NewReader("my file contents"), "custom-name.json", "application/json"),
})
if err != nil {
	panic(err)
}
fmt.Println(fileMetadata.ID)
```

Without the wrapper, a reader lacking `Filename()`, `Name()` and `ContentType()` methods is sent with an empty name as `application/octet-stream`.